**`sec-default@builtin`, the built-in guard**

`sec-default@builtin` is Claude Code's built-in guard, a policy mod loaded ahead of every mod that a user installs (a mod being a plugin that runs code inside Claude Code). Users can't turn it off. In the debug log it goes by `cc-plugin-sec-default`. Its source code is public, in the `mods/sec-default` directory of the `anthropics/claude-code` repository on GitHub.